**Q: On Claude Enterprise, can our design team and our engineering team each bring their own encryption key? I've seen per-workspace keys on Claude Platform and figured it would be the same.**

That model doesn't carry over. With customer-managed encryption keys (CMEK) on Claude Enterprise, the key protects the entire organization, and each organization can have just one key. If both teams belong to the same Claude Enterprise organization, the one key covers them both.

What you saw on Claude Platform is a different scope. There, and on Claude Platform on AWS and Claude Models on Google Cloud (Anthropic managed), a key protects a workspace, and several workspaces can share a key.